A customer-managed encryption key (CMEK) encrypts stored data, so it requires a workspace that retains data. Under legacy zero data retention (Legacy ZDR) on Claude Platform, Anthropic doesn't store your prompts or responses, and a key therefore can't be attached to that workspace. The workspaces that do accept a key are those on Standard data retention (30 days) and those using Enterprise Frontier Safeguards (EFS, in beta).